Claude Models on Google Cloud comes in two forms that Access Transparency, the Compliance API record of human access by Anthropic personnel, treats differently. The Google managed form is a partner-operated platform, as Amazon Bedrock is, and is not covered; its own transparency controls are the ones to refer to. On the Anthropic managed form, an organization with Enterprise Frontier Safeguards or Enterprise Data Controls has the feature turn on automatically for a workspace once it takes certain steps there.